The second `terraform apply` in a Claude Tag channel removal is the one that destroys the `anthropic_beta_claude_tag_slack_channel` resource, and the removal can't be undone. Two tasks come before it. First, look at the Slack channel in claude.ai, since removal also deletes configuration that Terraform doesn't show, the channel's list of plugins being one example. After that, export whichever transcripts you must keep; they identify the channel by its agent ID. Only Claude Enterprise organizations have the Claude Tag API, which is in beta.